A property-management firm has written a better maintenance-triage agent and wants its existing deployments to run on it, then wants the old agent gone. Everything is managed through the Anthropic Terraform provider. The catch is that destroying or replacing an agent permanently archives all of its deployments, even when the same apply repoints them.

Splitting the work across two applies keeps the deployments.

For the first apply, add a resource block for the new agent. Change each deployment's `agent` argument to refer to the new agent, and where that argument sets `version`, update the version as well. Turn off deletion protection on the old agent with `deletion_protection = false`. Then apply.

Wait for that apply to succeed. For the second apply, delete the old agent's resource block from the configuration and apply again.